**Summarizing a PDF versus marking it up**

For a plain summary of a PDF or an extraction of its text, no viewer is needed: Claude can read PDF files natively, and that route is faster for pure ingestion. This advice comes from the README of a plugin in Anthropic's anthropics/knowledge-work-plugins repository. When the task instead involves looking at the document, annotating it and downloading the marked-up copy, the interactive, visual tool meant for it is the PDF Viewer plugin.